An appliance repair service follows a branching routine: look up the warranty, check local stock only if the unit is covered, and otherwise go through outside suppliers until one has the part. The developer has been hand-coding these branches between model calls.

Multistep workflows and conditional logic are good uses for programmatic tool calling on the Claude API. Claude writes a single Python script that runs in a code execution container. The script can call tools serially or in a loop and decide the next step from an intermediate result. It can also include preprocessing and post-processing, such as tidying the serial number first and formatting the quote afterward. Claude is not sampled between the tool calls.

The developer adds the code execution tool (`code_execution_20260120` or later), puts `"allowed_callers": ["code_execution_20260120"]` on each tool, and selects a supported model such as `claude-opus-5-5`.